**Q: If I jump to Step 4 of the clinical-trial-protocol skill without finishing Step 3, it stops me, right?**

Yes. In Anthropic's anthropics/healthcare repository, Step 4 instructs Claude to check prerequisites before anything else. Claude reads `waypoints/02_protocol_metadata.json`, confirms that `step_3_status` is "completed", and checks that `waypoints/02_protocol_foundation.md` and `waypoints/03_protocol_intervention.md` both exist. When Step 3 is unfinished, the instruction is to display this error and exit:

```
Error: Step 3 must be completed before Phase 4.
Phase 3 status: [current status]

Please complete Step 3 first to generate intervention details (Sections 6-7).
```

With Step 3 complete, Claude moves on to the sample size calculation.